`oauth_connections.data` lists a user profile's connections to your app in the `GET /v1/user_profiles/{id}` response of Claude Platform OAuth (beta). A connection is the record tying a customer's Claude organization to the profile. The list is there for any status, whether `connected`, `disconnected` or `not_connected`, and it holds up to 100 entries. `truncated` is set when the list might be incomplete.